An agency developer tuning a wedding-speech drafter on the Claude API is about to send his client a table of timings with no comment. He worries that picking a winner would overstep.

The measured latency search, a staged comparison of many speed changes on an eval, does call for a pick. It produces two results side by side: the fastest eligible configuration (model, effort and thinking settings plus their changes) at no more than today's cost per task, and the fastest within the cost limit. He recommends one of the two and states what would change that choice.

The recommendation doesn't bind the client. The user decides, and may choose the other result or a different configuration altogether. The chosen changes are handed over as uncommitted edits or patch files, and are committed only on the user's word.